Ingrid's climate-modeling team keeps reference datasets on a Linux server. She wants Claude to consult them while helping with scripts, but not to edit them.

For SSH remote sessions, where Claude Code runs on the remote host, she sets `mode` to `ro` on that folder's `allowedWorkspaceFolders` entry. Claude Desktop 2.31226.0 or later then gives Claude Code on a Linux or macOS host permission rules that deny edits under the path. On earlier versions, the folder is allowed but not read-only, so Ingrid should check which version her team runs. The rules are Claude Code's own checks on what Claude does. They don't apply to the SSH user or to other programs running under that account. If the datasets must not change at all, she uses the host's file permissions to keep the SSH user from writing to them.